When a token rather than a Console session or a CLI login is needed to modify a telemetry destination, an API key will not do the job. Since the change announced in Anthropic's Claude changelog on December 16, 2026, Console API keys, Admin API keys included, can look at destinations and test them but cannot create, edit or remove them. The token that does carry those permissions is the `org:admin` token of a service account.